Overnight test runs of a game-QA agent on Claude Mythos 5.1 grow very long, so the developer wrote a summarizer that replaces old turns with a short recap before each request. Since then the agent loses its earlier reasoning whenever the recap kicks in.

The summarizer is client-side compaction, and preserved thinking counts that as an edit. Under this check, the Claude API validates each replayed `thinking` block against the conversation as the client sent it, and the recap changes what is sent. The API's own server-side features are treated differently. Threshold compaction and context editing happen on the API's side, so they never count as edits. For the QA agent, the fix is to remove the home-made summarizer, keep sending history append-only, and let server-side threshold compaction or context editing manage the growing context.